A freelance marketer named Tomás runs ads for a meal-kit client and has noticed the same three images wearing out with viewers while the audience stays too broad. Adspirer Social Ads, a paid social agent in the Claude marketplace for Meta Ads and TikTok Ads, covers both problems, according to its listing. On targeting, it builds and refines audiences using lookalike audiences, custom audiences and retargeting. On creative, it tests ads and catches creative fatigue, the drop in results when people have seen an ad too often, "before it costs you." It also writes and refreshes ad copy and primary text. Tomás can ask it in conversation to rework the targeting and supply new copy for the tired ads.